**Is there somewhere to put a changelog when I upload a plugin version to Claude, and will anyone see it?**

Yes, the `release_notes` form field. Create Plugin Version (`POST /v1/organizations/plugins/{plugin_id}/versions`, in the Plugins API for Claude Enterprise organizations) accepts it alongside the `files[]` parts of the `multipart/form-data` body. It's a string of up to 5,000 characters.

```bash
-F 'release_notes=Adds a review checklist for database migrations.'
```

The text is stored with that version and shown in the version history in claude.ai. The field is optional. The returned `PluginVersion` object gives `release_notes` back as you supplied it, or as null when the upload had none, so code that reads the response should handle null.